**Does the text editor tool keep backups for me?**

*I remember an `undo_edit` command in Claude's text editor tool, so I never bothered with backups. Still fine?*

Add your own backup system. The `undo_edit` command was removed in `text_editor_20250429`, and `text_editor_20250728`, the tool type for Claude 4 and later models, does not bring it back. An application that implements the text editor tool (`str_replace_based_edit_tool`) should copy files before allowing Claude to edit them, especially important or production code, so that mistakes can be recovered.

Location matters as well. Keep the backup directory outside the directories that Claude can edit, which puts the saved copies beyond the reach of the tool's commands. In practice, your handler makes the copy first and only then applies a command such as `str_replace` or `insert`.